**Page size when listing service accounts**

Twenty service accounts per page is what the Claude API uses when a request to `GET /v1/organizations/service_accounts` names no page size. A caller can ask for as few as 1 or as many as 100 at a time, and 100 is the ceiling for a single page. The number goes in the optional query parameter `limit` of List Service Accounts, an endpoint that takes an `org:admin`-scoped OAuth access token and not an Admin API key.

```
GET /v1/organizations/service_accounts?limit=100
```